# Review Comments: Adding Authorization to an MCP Client and a Local Server

The change under review adds authorization to two Model Context Protocol (MCP) components: a client that connects to servers over HTTP, and a small server that uses the STDIO transport. The author's summary reads:

> The client registers through Dynamic Client Registration only. It reads authorization server details through RFC 8414 only. The STDIO server reuses the same OAuth flow.

The comments below measure this against the MCP authorization specification, version 2026-07-28.

**1. Discovery: blocking.** The client supports OAuth 2.0 Authorization Server Metadata (RFC 8414) and nothing else. MCP clients MUST support that mechanism and OpenID Connect Discovery 1.0. An authorization server, the party that issues access tokens, is required to provide at least one of the two, so a conforming one could publish only OpenID Connect Discovery 1.0. This client would then have no means of reading its details. Please add the second mechanism.

**2. Registration: change requested.** OAuth 2.0 Dynamic Client Registration (RFC 7591) is allowed at the MAY level for clients and authorization servers, but it is deprecated. It remains in the specification for backwards compatibility with authorization servers that do not support Client ID Metadata Documents. The mechanism that MCP clients and authorization servers SHOULD support is OAuth Client ID Metadata Documents (draft-ietf-oauth-client-id-metadata-document-00). Please implement that, and keep the RFC 7591 path for the compatibility case if we need it.

**3. STDIO server: change requested.** The authorization flow is defined for HTTP-based transports. Implementations on STDIO SHOULD NOT follow it. Remove the OAuth flow from this server and have it retrieve credentials from the environment.